**Worked example: collecting an agent's reports in Python from self-hosted Claude Managed Agents**

An agent on a self-hosted Claude Managed Agents server has written reports under `/mnt/session/outputs`, and its turn has ended. Idle status doesn't prove that the files are stored, since a session can go idle first. Deleting the session would delete the outputs. The safe sequence with the preview Files API is to wait for the sync, check for errors, and then download.

This script uses the Python SDK, with the client pointed at your server:

```python
client = Anthropic()
session_id = os.environ["SESSION_ID"]
betas = ["managed-agents-2026-04-01", "self-hosted-files-2026-12-09"]
event_types: list = ["user.tool_result", "session.files_synced"]

# 1. Wait
for _ in range(60):
    events = client.beta.sessions.events.list(
        session_id, types=event_types, order="desc", limit=1, betas=betas
    )
    if events.data and events.data[0].type == "session.files_synced":
        break
    time.sleep(5)

# 2. Check for errors
errors = client.beta.sessions.events.list(
    session_id, types=["session.error"], betas=betas
)
print(errors.data)

# 3. Download
for file in client.beta.files.list(scope_id=session_id, betas=betas):
    if file.downloadable:
        with client.beta.files.with_streaming_response.download(
            file.id, betas=betas
        ) as content:
            content.stream_to_file(file.id)
```

Step 1 fetches the newest matching event every 5 seconds until `session.files_synced` replaces the last tool result. The SDK has no type for this preview event. Sixty tries cap the wait at 5 minutes, which matters because a turn that changed no outputs never produces the event.

Step 2 surfaces any outputs that the server couldn't store. Step 3 streams each downloadable file to disk. If the loop ran out without seeing the event, copying might still be under way, so verify that every report arrived before deleting the session.